The Claude API memory tool (`memory_20250818`), which keeps an agent's notes between sessions in application-managed storage, roughly halved the context of a follow-up session in the Claude Cookbook context engineering demo (March 20, 2026). Given Session 1's notes file of about 3,000 tokens, the Session 2 agent skipped four documents of about 27,000 tokens each and read only the four new ones. Its context stood at 170,401 tokens after those reads, against 332,824 tokens in the run whose memory was empty.